The server API key fills, in self-hosted Claude Managed Agents, the role that a Claude API key fills with the hosted service, meaning the Managed Agents service as Anthropic runs it. Requests sent to your own server are authenticated with this key. It comes from your deployment's setup, which generates it.